Optiver's model gateway is the route by which the trading firm's engineers reach Claude. Access through the gateway stays inside infrastructure that Optiver already governs. The firm also tests each new model before relying on it: every new model runs against a fixed evaluation suite, and work moves to that model only afterward.